**Q: I came across something called Lawve AI while looking at Claude add-ons. What is it?**

Lawve AI is a plugin listed in the Claude marketplace on claude.com, where it carries the tagline "Discover expert-written skills for legal work." The plugin lets you browse a curated library of legal AI skills. In this context, a skill is a set of practitioner-authored instructions for one specific legal workflow, such as contract review or NDA analysis. The marketplace page has an "Add to Claude" link for the plugin, and the catalog of skills is searched from inside Claude.